How can all Claude API traffic from one PHP client carry a trace header without editing each call? Set the header in middleware, which is code the Anthropic PHP SDK runs around each HTTP request. Three imports are needed: `Anthropic\Middleware`, `Psr\Http\Message\RequestInterface` and `Psr\Http\Message\ResponseInterface`. The class below calls `withHeader()` on the request, hands the result to `$next` so it gets sent, and is passed to the client as `new TracingMiddleware()`.

```php
use Anthropic\Middleware;
use Psr\Http\Message\RequestInterface;
use Psr\Http\Message\ResponseInterface;

final class TracingMiddleware implements Middleware
{
    public function handle(RequestInterface $request, \Closure $next): ResponseInterface
    {
        return $next($request->withHeader('x-trace-id', bin2hex(random_bytes(8))));
    }
}

$client = new Client(requestOptions: ['middleware' => [new TracingMiddleware()]]);
```